Roughly 21 days after service, or 60 / 90 days where service is waived, is the benchmark for checking a due date for a federal civil answer under FRCP 12(a). The service method determines what must be confirmed. An identical window applies when a Rule 12 motion to dismiss is filed in place of the answer under FRCP 12(b). These approximate ranges sit in the always-loaded federal plausibility table of Anthropic's legal-clinic plugin.